Register `betaRefusalFallbackMiddleware` on the TypeScript SDK client to get refusal fallback where the Claude API's server-side `fallbacks` beta parameter is not an option. That parameter re-runs a declined request on another model, but it is unavailable on Amazon Bedrock, Vertex AI and Microsoft Foundry. The docs also don't list it for Claude Platform on AWS. The middleware is client-side and takes the parameter's place on those platforms.